No minimum order is required when buying custom merch through the Claude plugin that shows live previews before purchase, according to the plugin's marketplace listing. Those previews cover different colors and different placements of a design, and they come from ideas the user types in. Once happy with what the previews show, the user can order. The plugin offering this is Fourthwall.